`config.cloud` is the part of the `anthropic_beta_environment` data source that describes an Anthropic Cloud environment. It contains two read-only nested blocks. `networking` is the network configuration policy, and `packages` is the package manager configuration. The data source is part of the Anthropic Terraform provider, which is in public beta and may introduce breaking changes.

```text
config.cloud.networking  (Attributes)
config.cloud.packages    (Attributes)
```